**`system.message` events and the `agent-memory-2026-07-22` header in the C# SDK**

`system.message` streaming events gained client support in version 12.31.0 of the Anthropic C# SDK, released on 2026-06-24. A separate release, version 12.35.0 on 2026-07-02, added a beta header whose name carries a later date than the release itself:

```text
agent-memory-2026-07-22
```